**Q: I work remotely and keep daydreaming about living abroad for a while, but I have no idea which countries I earn enough for. Can the Basic Docs plugin for Claude help me work that out?**

A: Yes. Basic Docs includes a component named `basicdocs-digital-nomad-visa`, which deals with a digital nomad visa for a remote worker and starts from that worker's income. According to the Claude marketplace listing, it covers the countries that the income reaches, then one chosen country, then that country's documents and forms. Everything is given in the government's own words and in the order to do it. The listing notes that Basic Docs is not legal advice and hands nothing in.